`~/.nuget/packages/anthropic/*/lib/*/Anthropic.dll` is the file to scan for class and property names of the Anthropic C# SDK for the Claude API. After a search turns up candidates, the next step is to use them in `Program.cs` and compile. A wrong member yields `error CS1061: 'X' does not contain a definition for 'Y'` within a few seconds. A `dotnet run` reflection probe is slower, since its first compile takes long enough to be backgrounded in many environments. The search does not surface snake_case wire names like `stop_reason`.

```bash
strings ~/.nuget/packages/anthropic/*/lib/*/Anthropic.dll | grep -i <term>
```